**Where in the Claude Help Center do I find the admin docs for logins and user accounts? I need to hook our team up to our company directory.**

Look for the collection named "Identity management (SSO, JIT, SCIM)" in the Claude Help Center. It covers configuring single sign-on (SSO), provisioning, and directory sync for a team, so connecting a company directory falls within its scope. The collection holds 15 articles. Five are general articles on topics such as SSO setup, JIT or SCIM provisioning, and switching your Identity Provider (IdP). The other ten are split between two sub-collections, "Setup by identity provider" and "Troubleshooting by identity provider", with 5 articles in each.